**Q: How do I delete a federation rule or a federation issuer? I can't find `.delete()` on either.**

A: Neither resource has one. In the Anthropic Python SDK, federation issuers and federation rules are both in the beta namespace, and both provide `archive` with no `delete` method:

```python
client.beta.organization.federation.issuers.archive(federation_issuer_id)
client.beta.organization.federation.rules.archive(federation_rule_id)
```

`client` is your SDK client. The first line sends POST /v1/organizations/federation_issuers/{federation_issuer_id}/archive and returns a `BetaFederationIssuer`. The second sends POST /v1/organizations/federation_rules/{federation_rule_id}/archive and returns a `BetaFederationRule`. Both are POST requests to an `/archive` path, not HTTP DELETE requests, and each takes the ID of the issuer or rule as its only argument.